Thinking off is a Claude API latency lever that applies to two kinds of wait. Where thinking is most of the output, having no thinking at all is an option beyond lower effort, and it is the steepest capability trade; both the typical wait and the slow tail should be checked. Where the complaint is silence before the first visible output, the relevant form is no thinking up front.